**What List Bundle Targets includes and omits**

List Bundle Targets (`GET /v1/organizations/claude_tag/bundles/{bundle_id}/targets`), a beta endpoint of the Claude API, is limited by ownership. It reports a Slack channel or Slack workspace only if the organization owns it. When a Claude Tag Bundle is attached to anything else, no Bundle Target exists for that attachment, and the response therefore has no entry for it. The list is a view of the organization's own channels and workspaces that carry the Bundle.